The traceability file, named `sep-NNNN.yaml`, is how SEP-2484 (created 2026-03-27) makes Model Context Protocol (MCP) conformance coverage auditable. Each normative statement in a SEP gets a row, and each row is either a check or a documented exclusion:

```yaml
requirements:
  - check: sep-1234-foo-present
    text: "MUST include `foo` in the response"
  - text: "MUST be rendered in a monospace font"
    excluded: "Client rendering; not observable at the protocol level"
```

The first row points to a check, and the second records why no check exists. Coverage counts as sufficient when the file is complete. MAY requirements need no rows.